Mateo's agency writes everything in Svelte. A client wants an interactive booking form that appears inside an AI chat, and Mateo assumes the team must learn React first. He has already blocked out two weeks for training.

He can cancel it. The form would be an MCP App, an HTML interface returned by a Model Context Protocol (MCP) server, and MCP Apps are built on standard web primitives. Any framework works, and so does none at all. The examples directory of the `modelcontextprotocol/ext-apps` repository includes six starter templates:

- React: `basic-server-react`
- Vue: `basic-server-vue`
- Svelte: `basic-server-svelte`
- Preact: `basic-server-preact`
- Solid: `basic-server-solid`
- vanilla JavaScript: `basic-server-vanillajs`

Mateo's team can begin with `basic-server-svelte`. The templates demonstrate recommended patterns for each framework, but they are examples rather than requirements, so the team is free to structure the app its own way.